**Q: To keep things simple I was going to grant `org:admin` to our app's service account, so one token handles billing and usage reports. Any downside?**

Don't add that scope. `org:admin` covers the whole Admin API, so it shouldn't go on the operator service account, the identity that your Linked billing app uses to bill requests, check a customer's status and call the unlink endpoint. That account's federation rule grants `workspace:developer` by default, not `org:admin`, and it's the wrong credential for usage reports.

To read usage for each user profile from the Usage and Cost Analytics API, use an Admin API credential instead. An OAuth access token with the `org:admin` scope works, and so does an Admin API key. Linked billing is part of Claude Platform OAuth, which is in beta.